**How to send Claude API traffic through a proxy with the Anthropic Java SDK**

**Step 1: check the JVM settings.** A client from the Anthropic Java SDK follows the JVM's proxy configuration by default. If the application already starts with a flag such as `-Dhttps.proxyHost`, the client uses that setting.

**Step 2: set the proxy in code if you prefer.** The client builder has a `proxy()` method that accepts a `java.net.Proxy` holding the proxy's hostname and port.

```java
import com.anthropic.client.AnthropicClient;
import com.anthropic.client.okhttp.AnthropicOkHttpClient;
import java.net.InetSocketAddress;
import java.net.Proxy;

AnthropicClient client = AnthropicOkHttpClient.builder()
    .fromEnv()
    .proxy(new Proxy(Proxy.Type.HTTP, new InetSocketAddress("proxy.example.com", 8080)))
    .build();
```

Despite its name, `Proxy.Type.HTTP` is also the right type for HTTPS requests, which it carries as well.

**Step 3: add credentials when required.** For a password-protected proxy, `proxy()` is not enough. Call `proxyAuthenticator()` on the same builder too.

**Step 4: leave TLS alone in most cases.** The builder also exposes `sslSocketFactory(...)`, `trustManager(...)` and `hostnameVerifier(...)` for HTTPS and SSL configuration. Most applications should call none of them. The system defaults contain special optimizations, and substituting other implementations can lose those.

**Step 5: replace the HTTP client only after trying the built-in options.** The SDK's network options should be tried first. If they don't meet the need, a customized `OkHttpClient` is possible: swap the `anthropic-java` dependency for `anthropic-java-core`, copy the `OkHttpClient` class out of `anthropic-java-client-okhttp` into your project, modify it, and use it to construct `AnthropicClientImpl` or `AnthropicClientAsyncImpl`.